Automatic model switching, when turned off in the Claude apps or Claude Code, changes what happens to a Claude Opus 5.6, Opus 5.5, or Opus 5 request that falls back. The conversation pauses instead of moving to another model. From there the user has two choices: edit the message and retry on the same Opus model, or manually send the same message to a less capable model.